# Handover note: working from an eligibility list file that the account team sent

You are taking over our zero data retention (ZDR) eligibility checks on Claude Platform. We serve Claude to other companies, our "end customers", and on the models that our terms cover we may offer ZDR only to the eligible ones.

**Where the list comes from.** Anthropic's eligibility list can be downloaded with the API, version by version. Our team can't use the API for this, so we take the second route: the Anthropic account team sends the list as a file. Each time, ask for the version's ID together with the file. It begins with `elst_`, and you will need it later.

**What a file is.** Every version is a complete CSV. One copy of a version serves all end customers. Because the list changes, a new version is your cue to look again at the companies that didn't match before.

**How we compare.** The file has a header row and the columns `legal_name` and `domains`. A company's domains are separated by semicolons, and the field can be empty. Compare each customer's legal name and primary domain, skipping personal email domains such as `gmail.com`. The work stays on our systems, with our tools or the account team's matching script, and customer names are not sent to Anthropic for it. Write down the version ID, the date and the result per customer.

**After a match.** ZDR is still off at that point. We also mark the customer as eligible, using the `elst_` ID, and separate their traffic. The customer has no task.

**Handling.** The list is confidential under our Agreement with Anthropic. Use it for eligibility checks only, and show it only to people in our organization who need it for that work.